Draft minutes must agree with what happened at the meeting, so a reviewer is asked to confirm four things before they circulate. The list of present and absent directors is compared with actual attendance. The quorum is confirmed as correct. Resolution language is checked carefully against what the board actually approved. Votes are verified, with any abstentions or dissents noted. These checks appear on the review checklist that the board-minutes skill in Anthropic's corporate-legal plugin has Claude add after the draft.